SECURITY.md, the security policy of the GitHub repository anthropics/claude-code-playground, opens by describing what the repository holds and what status it has. According to the policy, the repository contains sample code, demos and configuration examples. The policy says these materials are provided as-is and without support, and it states of the repository: "It is not an official Anthropic product."